About a quarter passed between design and live client deployment for the first agent, and the second needed half as long. A repeatable pattern was in place by iteration five, and it now gets new production agents into client environments within weeks. This timeline describes the Claude-based production agents of JAKALA, a Milan-headquartered data and AI company that builds them on the Claude Agent SDK, as reported in Anthropic's case study of the firm.